One-tenth, one-twentieth or one-fortieth of the base input price: what a cached token costs to read depends on which Claude model serves the request. The fortieth (2.5%) goes to Claude Fable 5.2 and 5.1 and to Claude Mythos 5.2 and 5.1. The twentieth (5%) covers Claude Opus 5.6 and 5.5 along with Claude Sonnet 5.6 and 5.5. The tenth (10%) is the general figure. These are the prompt cache read rates, and none of them holds across every model.